**Q: Since a self-hosted sandbox lives on my hardware, session history stays with me and gets kept on my schedule, right?**

That assumption is wrong. In Claude Managed Agents (beta), the choice between a cloud environment and a self-hosted sandbox decides where the agent's tools run and who secures the sandbox. It has no effect on how long Managed Agents keeps session history, and it doesn't change the compliance coverage of Managed Agents either. Both are the same under the two options.

Sessions are stateful resources, and their transcripts persist until you delete them. To control what is kept, store the events you want in your own logs and delete sessions you no longer need.